**MCPB: dependencies, offline use, and OAuth**

An MCP Bundle (MCPB, `.mcpb`) packages a local MCP server and its `manifest.json` for installation in Claude Desktop. Three characteristics define how self-contained it is. First, it bundles all of its dependencies. Second, it works offline. Third, it requires no OAuth. A remote connector, which runs on the developer's servers over HTTPS, is the option to choose when OAuth flows with server-side token management are needed.